"Start specific, consolidate later" is the recommended way to grow a collection of Agent Skills for Claude. Teams begin with narrow Skills tied to one workflow and avoid broad, multipurpose ones. As patterns emerge across the organization, related Skills are consolidated into role-based bundles. A merge should happen only when the consolidated Skill's evaluations confirm performance equivalent to the Skills it replaces. For example, `formatting-sales-reports`, `querying-pipeline-data`, and `updating-crm-records` can later become `sales-operations`.